**Design note: a skill download report built on the Claude Compliance API**

*Goal.* Show administrators which skills members copy to their devices, using the `claude_skill_downloaded` activity (object `ClaudeSkillDownloaded`) from GET `/v1/compliance/activities`.

*What is counted.* The activity is recorded when a member explicitly downloads a skill's files. Three actions qualify: using the Download action in Claude, saving a single file from the skill viewer, and asking one of their Claude apps to install the skill.

*What is not counted.* Background syncs to the Claude apps leave no such activity. Viewing a skill in the app is also unrecorded, as is a service reading a skill on the member's behalf. The report is therefore titled "explicit downloads", since it measures neither views nor every copy that reaches a device.

*Grouping keys.* Rows are grouped on two required fields. `skill_id` identifies the skill. `download_kind` says how much was taken: "bundle" for the whole bundle, "file" for one file, "instructions" for only the instructions, or "unspecified".

*Nullable columns.* These fields are optional and need empty cells:

- `scope` is "organization" for the organization's skill, "personal" for a member's own skill, or "unspecified".
- `owner_user_id` names the member who owns the skill and is unset for an organization-owned skill.
- `plugin_id` identifies the plugin that carries the skill, if there is one.
- `marketplace_id` identifies that plugin's marketplace, if any.
- `skill_name` supplies the display label, with `skill_id` as the fallback.
- `skill_version` gives the downloaded version and is unset for an unversioned skill.